**Q: My worry is the risk I don't know to ask about. Can Claude look for things in a company's filings that I haven't specified?**

It can, if you invite it. Claude Opus 5.5 works through more of an analysis before asking for direction, and it reads across documents in ways that catch what a surface read won't. An open instruction often surfaces findings you didn't know to look for:

```
flag anything that changes the investment thesis
```

Another version is "Tell me what I should be worried about that I haven't asked about." Upload the full filing set together so that cross-document findings can surface, and trace any finding that changes your valuation back to the filings before acting on it.